A school administrator has exactly one chore he wants Claude to handle the same way every time, and he wonders how little he can build to get there. The minimal template in the create-cowork-plugin skill answers this. The skill belongs to the cowork-plugin-management plugin in Anthropic's knowledge-work-plugins repository, and its file `references/example-plugins.md` describes the template as a simple plugin with one skill and no other components.

The sample is called `meeting-notes` and consists of three files: `.claude-plugin/plugin.json`, `skills/meeting-notes/SKILL.md` and `README.md`. It has no agents, no hooks and no `.mcp.json`. Its manifest is short:

```json
{
  "name": "meeting-notes",
  "version": "0.1.0",
  "description": "Generate structured meeting notes from transcripts",
  "author": {
    "name": "User"
  }
}
```

To adapt it, he keeps the three-file structure and writes his own chore's instructions in `SKILL.md`.